Retry or reply? For broken streamed tool input on the Claude API, the choice depends on whether the call has an identifier. JSON that makes the Python SDK raise `ValueError` leaves none, so the turn is re-sent. Input that parses but fails the client's validation comes with `block.id`, so the loop skips the tool and reports the rejected arguments (`args`) back:

```python
{"type": "tool_result", "tool_use_id": block.id, "is_error": True,
 "content": json.dumps({"INVALID_JSON": json.dumps(args)})}
```

The arguments are serialized to a JSON string and placed under the key `INVALID_JSON`.